**When is a low `max_tokens` a good way to keep Claude's output short, and when does it backfire?**

`max_tokens` is a hard ceiling on the length of the response that Claude generates. Once the response reaches that many tokens, the Claude API cuts it off, possibly in the middle of a sentence or even a word.

It's usually most appropriate for multiple-choice or short-answer responses in which the answer appears right at the start, like a quiz grader whose reply opens with the letter "B." Losing the tail costs little there. It backfires on something like an email draft, where a truncated ending is visible to the reader. Treat it as a blunt technique that might need post-processing. For prose, asking Claude directly for a sentence or paragraph limit is another option.